A sales team reviewing its HubSpot deals may want to look at win rates, stage aging, forecast categories and the quality of deal amounts, as well as the deal pipelines themselves. Analysis of those five subjects is the listed job of a single Agent Skill. It ships in the Claude marketplace plugin HubSpot Skills - Automations.app under the name hubspot-deals-and-forecast.